**The five phases of a GCP-to-AWS move with the Migration to AWS plugin**

Migration to AWS is a plugin in the Claude plugin marketplace. When it moves infrastructure from Google Cloud Platform (GCP) to Amazon Web Services (AWS), it proceeds through five phases in a fixed sequence.

**Phase 1, Discover.** The plugin parses the project's Terraform files and builds an inventory of the GCP resources they define.

**Phase 2, Clarify.** Migration requirements are gathered from the user by means of a structured questionnaire.

**Phase 3, Design.** Every GCP service is matched to its AWS equivalent. Two examples given in the plugin's listing are Cloud Run, which maps to Fargate, and Cloud SQL, which maps to RDS.

**Phase 4, Estimate.** Monthly AWS costs are projected, together with an analysis of return on investment (ROI).

**Phase 5, Execute.** The last phase creates an implementation timeline, accompanied by a risk register.

A user does not have to finish all five phases in one sitting. The plugin tracks progress across sessions in timestamped migration directories. Someone who completes Discover and Clarify in one session can return in a later session and resume where they left off, going on to Design, Estimate and Execute.